# Code review: an MCP form mode elicitation request

A Model Context Protocol (MCP) server, targeting the 2026-07-28 specification, asks the user for setup details with form mode elicitation, which collects structured data through the client. The submitted request breaks two rules:

```json
{
  "method": "elicitation/create",
  "params": {
    "mode": "form",
    "message": "Set up your report",
    "requestedSchema": {
      "type": "object",
      "properties": {
        "apiKey": { "type": "string" },
        "schedule": {
          "type": "object",
          "properties": { "start": { "type": "string" } }
        }
      }
    }
  }
}
```

**Correct as written.** A form request MUST set `mode: "form"` or omit `mode`, and it must include `requestedSchema`, a restricted JSON Schema object describing the expected response. Both are present.

**Blocking: `apiKey`.** Form mode MUST NOT be used for passwords, API keys, access tokens or payment credentials. That interaction MUST move to URL mode, which directs the user to an external URL so the secret does not pass through the client.

**Blocking: `schedule`.** Form schemas are flat objects of strings, numbers, booleans and enums, with multi-select enums as the only arrays. Nested structures are intentionally unsupported to keep the client experience simple.

**Suggestion: add constraints.** Clients can use the schema to generate forms, validate input before sending and guide the user. Strings accept `title`, `description`, `minLength`, `maxLength`, `format` and `default`, and the formats are `email`, `uri`, `date` and `date-time`. Numeric fields use `"number"` or `"integer"` with `minimum`, `maximum` and `default`. Booleans take `title`, `description` and `default`.

The revised properties:

```json
{
  "start": { "type": "string", "format": "date", "title": "Start date" },
  "rows": { "type": "integer", "minimum": 0, "maximum": 100 }
}
```